# How to set up an event, its co-editors and its access links with the Zoom Events API

These steps use the paths listed in the Events API reference of the partner-built Zoom plugin for Claude. Each path is appended to the base URL `https://api.zoom.us/v2`, and each begins with `/zoom_events`, the prefix shared by the event, file and hub endpoints. Names in parentheses are operation IDs.

1. **Create the event.** Send POST to `/zoom_events/events` (`createEvent`). A GET to that path (`getEvents`) lists events.
2. **Review or change it.** At `/zoom_events/events/{eventId}`, GET (`getEventInfo`) reads the event, PATCH (`updateEvent`) updates it and DELETE (`deleteEvent`) deletes it. Event actions have a path of their own and use POST: `/zoom_events/events/{eventId}/event_actions` (`EventActions`).
3. **Manage co-editors.** One PATCH to `/zoom_events/events/{eventId}/coeditors` (`coeditoractions`) covers both adding and removing them. GET on that path (`getCoEditors`) returns the list.
4. **Create an access link.** Send POST to `/zoom_events/events/{eventId}/access_links` (`createEventAccessLink`), and list the event's links with GET on the same path (`getEventAccessLinks`).
5. **Maintain a link.** The path `/zoom_events/events/{eventId}/access_links/{accessLinkId}` accepts GET (`GetEventAccessLink`), PATCH (`updateEventAccess`) and DELETE (`deleteEventAccessLink`).

Written as full URLs, the main write calls are:

```
POST  https://api.zoom.us/v2/zoom_events/events
PATCH https://api.zoom.us/v2/zoom_events/events/{eventId}/coeditors
POST  https://api.zoom.us/v2/zoom_events/events/{eventId}/access_links
```